"Did my release-notes workflow from the Claude app actually make it to my terminal?" a mobile developer wonders, after trying a few prompts and guessing from the answers. Guessing isn't needed, because Claude Code can list what it loaded. The workflow is a skill, and skills enabled in a Claude account sync into Claude Code. Inside a session, he runs:

```
/skills
```

Skills that came from his Claude account appear under the heading **claude.ai sync**. For them to show up, Claude Code has to be v2.1.273 or later and signed in with that same Claude account. They don't sync when Claude Code uses an API key or runs on a cloud provider such as Amazon Bedrock.